**Old messages are free the second time; fresh output is not**

A `grep` command returns 1,200 tokens, and the client sends them to Claude behind the whole prior conversation. The prior conversation was counted earlier and adds nothing now. The 1,200 tokens are unseen, so they are deducted, and so is anything Claude then thinks, writes or requests through another tool call. The block holding that output is a `tool_result`, and the allowance it reduces is the task budget: `task_budget` in `output_config`, a Claude API beta that needs the `task-budgets-2026-03-13` header.